**`"first-wins"` for Claude Code managed sources**

`"first-wins"` is the default value of the Claude Code `managedSourcesBehavior` key, which governs machines that receive more than one managed settings source. Under it, Claude Code selects a single source by rank and ignores the sources ranked lower. The exception is a set of keys that Claude Code reads from every admin source (remote settings, MDM or OS-level policy, and managed settings files). To see the outcome on a machine, run this inside Claude Code, which reports the source used and those skipped:

```text
/status
```